The output of a piece of work decides which of two Anthropic tools a life sciences team should pick, according to the Claude Science product guide. If the work ends in an analysis, a figure or a result, the guide directs the team to Claude Science, the research application built for scientists. If it ends in software that ships to other teams, the guide's choice is Claude Code, the command-line interface for software engineering.